Companies that want one customer interface uniting several products and capabilities typically let the team owning each capability build its own agent, then have a central platform team add an orchestrator. That orchestrator may direct subagents, or a single agent may call specific agents exposed as MCP tools. Too often, Anthropic says in "Building agents: When to fold subagents into your main agent loop," every team or problem type gets a subagent and the architecture mirrors the org chart, which the article describes as Conway's law at work.